**Claude Haiku 4.5, want it to think before answering. Adaptive or budget?**

Use a budget. Adaptive thinking isn't available on Claude Haiku 4.5, which has only extended thinking, the setting that fixes a thinking budget with `budget_tokens`. A Claude API request in Python looks like this:

```python
import anthropic

client = anthropic.Anthropic()

response = client.messages.create(
    model="claude-haiku-4-5-20251001",
    max_tokens=16000,
    thinking={"type": "enabled", "budget_tokens": 10000},
    messages=[{"role": "user", "content": "Which is cheaper per ounce: 12 oz for $3 or 20 oz for $4.50?"}],
)
```

Claude Opus 4.5 is in the same position, and that model is itself deprecated. On either one, keep `budget_tokens` until you move to a model that has adaptive thinking. Change the setting when you do: extended thinking is deprecated on Claude Opus 4.6 and Claude Sonnet 4.6, and Claude 4.7 and later models return a 400 error for `"enabled"`.